**A stored `reply_mode` cannot be cleared**

`reply_mode`, which governs how Claude takes part in a Slack channel under Claude Tag, can be changed once stored but never cleared. Null sent to a channel that stores a mode is refused. Null sent to a channel that stores none changes nothing. A caller of the beta Claude API who wants Claude's default behavior sends `automatic`, as in this Set Up Slack Channel body.

```json
{
  "slack": {"channel_id": "C0456EFGH", "workspace_id": "T0123ABCD"},
  "settings": {"reply_mode": {"type": "automatic"}}
}
```